**When PHI and a 30-day retention requirement meet**

Protected health information (PHI) can't go through a workspace with 30-day retention if the Business Associate Agreement covers PHI only under zero data retention. Yet Covered Models, including Claude Fable 5.1, require 30-day retention unless the organization qualifies otherwise. The way to combine PHI with such a model on the Claude API is a separate HIPAA-ready organization, arranged by contacting the account team or Anthropic support. PHI stays unsent until their confirmation of readiness arrives.